The live pin in the claude-tag-oncall plugin for @Claude Tag in Slack is the one pinned post an incident has at a time. When an investigation starts, its status message, which Claude edits in place as steps complete, is pinned and supersedes the init-time pin. If the incident closes with a postmortem, the postmortem's pinned post supersedes the status message in turn.